**`open_telemetry` in code: omitted nested keys use their defaults**

`open_telemetry` passed to an Anthropic SDK client replaces that option's environment variables in full, nested keys too. The same holds for `openTelemetry` in TypeScript, Java and PHP, `OpenTelemetry` in C#, `option.With…()` in Go and `.open_telemetry()` in Rust. Consider this Python client, in a process where `ANTHROPIC_OPEN_TELEMETRY_TRACES_MAX_CONTENT_BYTES` is set:

```python
client = Anthropic(open_telemetry={"traces": {"content_mode": "content"}})
```

The code doesn't mention `max_content_bytes`, so the span content limit is the 0.75 MB default and the variable's value goes unused.